**Is `claude-1.3` still callable on the Claude API?**

*I know the earliest Claude 1 releases are gone, but 1.3 was the last of that line, so I assumed it was kept around.*

It wasn't kept. All four Claude 1 model IDs were retired together on November 6, 2024: `claude-1.0`, `claude-1.1`, `claude-1.2` and `claude-1.3`. A retired model is no longer available, and requests to it fail; on the Claude API, the Messages API answers with a 404 `not_found_error`. Switching between the Claude 1 point releases won't help, since they share the same retirement date. Anthropic's recommended replacement for each of the four is Claude Haiku 4.5, whose ID is `claude-haiku-4-5-20251001`.